# Lookup card: four Claude API 400 messages and what they ask for

A 400 from the Claude API is an `invalid_request_error` and isn't retryable. Several of its messages identify the cause directly for a person reading logs.

**`"thinking.type.disabled" is not supported for this model`**
The request went to Claude Opus 5.6, Claude Sonnet 5.6 or Claude Opus 5.5. It contained `thinking: {type: "disabled"}` or `budget_tokens`, so search for both even though the text mentions only the first. Remove `thinking` and set depth with `output_config.effort`; leaving it unset gives `medium`.

**`To turn thinking off on this model, send "thinking": {"type": "between_tools"} ...`**
Claude Sonnet 5.5 received `disabled`. Follow the hint only within its limits: effort at `high` or below, nothing else inside `thinking`, and no per-message effort change. Sent at `xhigh` or `max`, or to any other model, `between_tools` triggers another 400. Keeping thinking on at a lower effort is also a valid fix.

**`does not support tool types: computer_20251124`**
The older computer use tool reached Claude Opus 5.6, Claude Sonnet 5.6, Claude Opus 5.5 on the Claude API, or Claude Fable 5.2 or Claude Mythos 5.2 outside Amazon Bedrock. Substitute `{type: "computer_toolset_20260801"}`, dropping the beta header, `name` and display size. The agent loop also needs changes for member tool calls.

**`block_binding: Extra inputs are not permitted`**
The body holds `thinking.block_binding`, but the beta header `thinking-binding-controls-2026-08-01` is absent. Add it if the platform offers the controls beta. If it doesn't, remove the field and fall back to strip-and-retry, which means removing the affected thinking blocks from the history and sending the request again.